**Do I have to connect Google Drive to do a heuristic audit of competitors?**

*Someone told me Claude Cowork can't produce the teardown unless Drive is hooked up. Most of my material is on my laptop anyway.*

That's mistaken: the Google Drive connector is optional for a competitive heuristic audit in Claude Cowork. With your files in a local working folder that you've given Claude access to in the Claude desktop app, Claude reads from that folder and writes the scored teardown back to it.

Drive is worth connecting in two cases. It lets Claude read your competitor docs folder, and it lets Claude write the teardown back as a shareable Doc.